**`data:` lines in the gateway streaming test**

The `data:` lines are what to watch when a request with `"stream": true` is sent to an LLM gateway's `/v1/messages` endpoint during a Claude Code rollout. On a gateway that passes server-sent events through as they come, the lines show up incrementally. A pause followed by the entire response in one piece is the failure pattern: the gateway is buffering, and buffering stalls Claude Code.